Comments under livestreams are currently sorted into just two labels, "spam" and "abuse", and the app's developer finds that conspiracy posts and shared pirated links fit neither. She wants a fuller starting list to give Claude.

Anthropic's content moderation example for a social media platform offers one. In Python, it names twelve categories considered unsafe:

```python
unsafe_categories = [
    "Child Exploitation",
    "Conspiracy Theories",
    "Hate",
    "Indiscriminate Weapons",
    "Intellectual Property",
    "Non-Violent Crimes",
    "Privacy",
    "Self-Harm",
    "Sex Crimes",
    "Sexual Content",
    "Specialized Advice",
    "Violent Crimes",
]
```

Each string is a moderation category, a kind of content that Claude should flag. The list keeps violent and non-violent crimes apart, and it treats sex crimes and sexual content as separate entries. These twelve are an example and can be customized, so the developer compares them with her own sample comments and adjusts the list to what the livestream app needs.